The Template Population Workflow is the procedure that the pitch-deck skill in anthropics/financial-services gives Claude for filling an empty pitch deck template with source data. It has five phases, which the skill presents as a checklist to copy and track:

```
Pitch Deck Progress:
- [ ] Phase 1: Extract and validate source data
- [ ] Phase 2: Map content to template sections
- [ ] Phase 3: Populate slides with proper formatting
- [ ] Phase 4: Validate → Fix → Repeat until clean
- [ ] Phase 5: Final verification
```

Data work comes first, slide population sits in the middle, and checking takes up the last two phases.